**Why a claude.ai plugin can arrive after a terminal session starts**

In the terminal, Claude Code v2.1.273 or later fetches the plugins enabled for your claude.ai account as a background job, and that job can still be running once you have begun typing. If it then adds or removes one of those plugins during an interactive session, you may see `Plugins changed. Run /reload-plugins to activate.` Running `/reload-plugins` in that session applies the update. Ignoring the notice also works, because the change can be left until you next launch Claude Code.